`output_config.effort` controls thinking depth in Claude API requests that use adaptive thinking, supported on Claude 4.6 and later models and Claude Mythos Preview. The Java and PHP SDKs write it `outputConfig.effort`, and C# and Go write `OutputConfig.Effort`. In Python:

```python
output_config={"effort": "high"}
```

When migrating from extended thinking, don't translate the old `budget_tokens` number into a level. Begin with the recommended effort levels, then compare levels on your own evaluations.